Everything at a camping-gear retailer runs on Claude Models on Google Cloud (Google managed). An engineer sketching a returns-handling agent wants it to pull order, warranty and stock details at once, and has penciled in Managed Agents for the design.

Multiple tool calls in one response are called parallel tool use, and its availability depends on platform and API. For four platforms, namely Claude Models on Google Cloud (Google managed), Amazon Bedrock, Amazon Bedrock (bedrock-runtime) and Microsoft Foundry, it is listed only under the Messages API, as Available for all models. Managed Agents has no entry for them.

The Managed Agents entry, in beta for all models, belongs to the Claude API, Claude Platform on AWS and Claude Models on Google Cloud (Anthropic managed). On the retailer's current platform, the listed route is the Messages API, where parallel tool use is on by default.